`asyncio.Lock` protects shared state in the alternative design that Claude offers in the Claude Cookbook "Memory & context management with Claude Sonnet 4.6" (published May 22, 2025). It is meant only for async Python code that absolutely must accumulate results on the instance, for example for streaming or progressive updates. Claude strongly prefers the stateless design that returns results directly.

```python
def __init__(self, base_url: str):
    self.base_url = base_url
    self.responses = []
    self.error_count = 0
    self._lock = asyncio.Lock()

# inside fetch_all()
for coro in asyncio.as_completed(tasks):
    result = await coro
    async with self._lock:
        if "error" in result:
            self.error_count += 1
        else:
            self.responses.append(result)
```